**Q: We run on Claude Platform on AWS and use AWS credentials. How do we download an eligibility list file from there?**

Call the Download Eligibility List endpoint on the regional AWS host and sign the request with SigV4, the AWS request-signing scheme that curl applies through `--aws-sigv4`:

```bash
curl https://aws-external-anthropic.$AWS_REGION.api.aws/v1/user_profiles/eligibility_lists/$ELIGIBILITY_LIST_ID/content \
    -H 'anthropic-version: 2026-10-21' \
    -H 'anthropic-beta: platform-efs-attestation-2026-11-05' \
    --aws-sigv4 "aws:amz:$AWS_REGION:aws-external-anthropic" \
    --user "$AWS_ACCESS_KEY_ID:$AWS_SECRET_ACCESS_KEY" \
    -H "x-amz-security-token: $AWS_SESSION_TOKEN" \
    -H "anthropic-workspace-id: $ANTHROPIC_AWS_WORKSPACE_ID"
```

`ELIGIBILITY_LIST_ID` is the `elst_...` ID of the version to download. Your access key and secret go in `--user`, the session token goes in `x-amz-security-token`, and the workspace goes in `anthropic-workspace-id`. The beta header is required, and the endpoint is available only to platforms Anthropic has approved for it.